**Personal preferences that stay out of git**

Three teachers share a Claude Code plugin for drafting quizzes. Each wants a different default difficulty, and none wants to overwrite the others' choices in their shared repository.

The plugin-dev plugin treats user configuration as settings, kept in `.local.md` files. Phase 5 of its `/plugin-dev:create-plugin` command has Claude load the plugin-settings skill and then take four steps. Claude creates a settings template in the README. It creates an example `.claude/plugin-name.local.md` file, which serves as documentation. It implements settings reading in hooks or commands as needed. Finally, it adds this pattern to .gitignore:

```
.claude/*.local.md
```

With that line in .gitignore, git ignores each teacher's local settings file, while the README template shows all three what such a file looks like.